**Questions and answers on judging research impact**

These answers reflect the Optimization Function Selection skill in Anthropic's bio-research plugin, found in the anthropics/knowledge-work-plugins repository. The skill sorts projects into basic science, technology development and invention, and it judges each on two axes.

*Why do trainees and PIs, or authors and referees, so often disagree about a project?*
The skill says a common cause is a misunderstanding about the category that the project belongs to. It traces the root of the conflict, in many cases, to evaluation criteria that were never articulated clearly.

*Must a basic science project both teach a lot and be very general?*
No. A high score on either the amount learned or the generality of the object of study yields substantial impact. To judge this, the skill asks how many systems or organisms are covered, whether understanding of a fundamental process changes, whether textbooks will need rewriting, and which new questions open up.

*Does the same logic hold for tools?*
Yes. In Technology Development, a high score on wide use or on criticality is enough. A "Critical Rule" sets the lower limit: a tool that will not be widely used and is not critical for an application probably isn't worth building. The scientist should consider how many labs would adopt it, the fraction of experiments for which it is the enabling technology, what becomes newly possible, and the difficulty of implementation.

*How is translational, frugal science or global health work assessed?*
The Typical Invention/Application framework asks which problem is solved, how many people have it, how much their lives improve, and the cost per person helped. Its examples are the Foldscope paper microscope, accessible to millions of students globally, neglected tropical disease interventions counted in quality-adjusted life years per $100, and medical devices counted by patients who can access treatment.